# Decision guide: push Claude Haiku 5.5 higher, or try Claude Sonnet 5.6?

Suppose an agent on Claude Haiku 5.5 misses your quality bar. The first control to examine is effort (`output_config.effort` in the Claude Messages API), which on this model is the main influence on thinking, and through it on quality, latency, and cost.

**Is the agent at `low`?** That level is the cheapest and fastest, and it is meant for chat, short tool tasks, and simple high-volume requests. Given a long agent prompt, Claude Haiku 5.5 at `low` more often stops early or omits a search or a check. Go to `medium`.

**Is it at `medium`?** This is the default and the recommended start for most work, agentic coding included. Move to `high` if the job is knowledge work, a longer agent task, or one that demands strict instruction following.

**Is it at `high` and still short?** Claude Haiku 5.5 supports all five levels, but `xhigh` and `max` are justified only where your evals show a gain in quality. The model targets high-volume, latency-sensitive tasks such as classification, extraction, and routing, so at those two levels also measure performance, cost, and speed against Claude Sonnet 5.6.

**Setting up the Claude Sonnet 5.6 side.** A tight output limit can distort the comparison. Thinking counts toward `max_tokens` (spelled `maxTokens` in Java and PHP, and `MaxTokens` in C# and Go), and Claude Sonnet 5.6 can hit the limit before producing an answer, particularly at `max`. When a test run ends that way, reduce effort or increase the limit, as far as 128,000 tokens. Stream the response when the limit is large.